Citations arrived as a capability of the Claude API on January 23, 2025. Its function was source attribution: Claude could indicate the sources of the information it provided. The launch shared its date with another Messages API addition, which was support for plain text documents and custom content documents.